Tomás administers the Claude API for a university lab and wants usage split by team and by model. His current export shows a `model` column and a `workspace_id` column that are both empty in every row.

The export comes from the legacy endpoint `GET /v1/organizations/usage_report/messages`, where such fields are `null` unless the report is grouped by them. The `group_by[]` parameter accepts any subset of `account_id`, `api_key_id`, `context_window`, `inference_geo`, `model`, `service_account_id`, `service_tier`, `speed` and `workspace_id`.

```bash
curl -G https://api.anthropic.com/v1/organizations/usage_report/messages \
    -H 'anthropic-version: 2026-10-21' \
    -H "Authorization: Bearer $ANTHROPIC_API_KEY" \
    -d 'starting_at=2025-08-01T00:00:00Z' \
    -d 'group_by[]=model' \
    -d 'group_by[]=workspace_id'
```

With one or more groupings, the `results` list of each time bucket (reporting interval) may hold multiple items, so his parser must loop over them. For a new integration, `GET /v1/organizations/analytics/usage` is the endpoint to use.